The date and the `-v1:0` suffix drop away when an Amazon Bedrock call moves from Claude Haiku 4.5 to Claude Haiku 5.5: `global.anthropic.claude-haiku-4-5-20251001-v1:0` turns into `global.anthropic.claude-haiku-5-5`. For either model, the leading `global.` can be traded for a regional prefix. Those rules belong to the `bedrock-runtime` endpoint. Code that sends the shorter `anthropic.claude-haiku-4-5` changes it to `anthropic.claude-haiku-5-5`, the form used by the `bedrock-mantle` endpoint.